`organization_id` is the argument in the Anthropic Terraform provider block that holds your Claude Enterprise organization's ID when you manage Claude Tag (beta, Claude Enterprise only). You can read the value in claude.ai under **Settings > Account**, where it is labeled **Organization ID**, as long as that organization is the active one. The provider also needs an Enterprise Admin API key for the same organization. If the key belongs to another organization, the organization pin stops the provider.